A backend engineer named Tomasz is writing an input check for an internal deployment tool at a logistics company. The tool uploads updated skill files to the Claude API, and he plans to reject any skill identifier that does not match a fixed pattern and character count copied from one sample value.

That check is fragile. The Claude API's Create Skill Version endpoint, `POST /v1/skills/{skill_id}/versions`, takes `skill_id` as a path parameter: a string that uniquely identifies the skill receiving the new version. A value looks like `skill_01JAbcdefghijklmnopqrstuvw`, but the format and length of skill IDs may change over time. Tomasz drops the pattern, stores the ID as a string with no fixed length, and inserts it into the path unchanged.